Relying on Anthropic's text watermark, the mark on text from supported Claude models, involves a pitfall when a framework or client library sits between the application and the Claude API. That layer might set `temperature`, `top_p`, or `top_k` on the developer's behalf. On Claude Opus 4.6, Claude Sonnet 4.6, Claude Opus 4.5, Claude Sonnet 4.5, Claude Haiku 4.5, and Claude Opus 3 (model access on request), a non-default value for any of these sampling parameters might leave output unwatermarked. Leaving them out of one's own code may therefore fall short.